A team rewrites its map annotation backend in another language, including a Python helper that predicts the size to which Claude shrinks an oversized image. Nearly all outputs match the old version, but a few heights differ by one pixel.

The line to inspect is the one that derives height from a candidate width `w`, where `aspect` is the original width divided by the original height:

```python
h = max(round(w / aspect), 1)
```

Python's `round()` sends exact halves to the even neighbor, so 818.5 becomes 818 and 819.5 becomes 820. The Claude API's resize calculation rounds the same way. A port that always rounds halves upward turns 818.5 into 819 and disagrees with the API.

The team should use a half-to-even rounding routine in the new language and add exact halves to its tests.